**`oauth`, `oauth2`, `bearer`? Which `type` string does a Managed Agents vault want for an MCP server that uses OAuth?**

The value is `mcp_oauth`. In the Claude Managed Agents beta, a vault holds credentials for MCP servers, and the PHP SDK describes each credential in an `auth` array. Put `'type' => 'mcp_oauth'` at the top level of that array, beside `mcp_server_url`, `access_token`, `expires_at` and a nested `refresh` array.

```php
$credential = $client->beta->vaults->credentials->create(
    vaultID: $vault->id,
    displayName: "Alice's Slack",
    auth: [
        'type' => 'mcp_oauth',
        'mcp_server_url' => 'https://mcp.slack.com/mcp',
        'access_token' => 'xoxp-...',
        'expires_at' => '2026-04-15T00:00:00Z',
        'refresh' => $refresh, // token endpoint, client ID, scope, refresh token, endpoint auth
    ],
);
```